**Two "Limit reached" messages for MCP tunnels in claude.ai (Claude Enterprise)**

*Writing our helpdesk notes. What's behind the "2 certificates" message and the "10 tunnels" message?*

They refer to different scopes.

"Limit of 2 certificates reached" concerns a single tunnel. It already has 2 certificate authority (CA) certificates that aren't revoked, and expired ones are part of that count. The same limit can also show up as a setup failure instead of this message.

"Limit of 10 tunnels reached" concerns the whole Claude Enterprise organization, which has 10 tunnels that aren't archived. Each research preview tunnel in claude.ai counts as one of the 10.

For the notes: revoked CAs drop out of the first count, and archived tunnels drop out of the second.